**Two different keys in an EFS storage setup**

Setting up customer-owned storage on Amazon S3 for Enterprise Frontier Safeguards (beta) involves creating a KMS key for the bucket, and Anthropic checks that key when it tests your setup. A second key is left to your decision for each workspace that uses the storage. You can go without it, since Anthropic doesn't require it, although Anthropic's recommendation to use it is a strong one. That additional key is the customer-managed key.